The stop reason `model_context_window_exceeded` tells you that a Claude Opus 5.6 response ended because it filled the context window. Code migrating from Claude Opus 4.1 should handle it, since Claude Opus 5.6 accepts a request whenever the input fits. In the Python SDK, compare it with the response's `stop_reason`:

```python
response = client.messages.create(...)

if response.stop_reason == "model_context_window_exceeded":
    # Handle context window limit appropriately
    pass
```